**Mixing user replies and tool results with thinking on**

An agent that pauses between tool calls to ask its user for confirmation receives ordinary text replies as well as tool results. With thinking enabled on Claude Sonnet 4.6, those replies do not invalidate the Claude API messages cache, because earlier thinking stays in context. The same default applies to later Sonnet models, Opus 4.5 onward including Opus 5.6, Haiku 5.5, Mythos Preview, Mythos 5, 5.1 and 5.2, and Fable 5, 5.1 and 5.2. The behavior is called preservation of previous-turn thinking blocks.